**How to follow the Tahoe Lead Removal Project's research method**

The Tahoe Lead Removal Project is a community group that worked to have six miles of lead cable removed from Lake Tahoe. Anthropic's case study argues that its method, using Claude to synthesize historical documents, regulatory requirements and technical specifications, is a replicable framework for other communities. These steps describe what the group did.

1. **Begin with the original technical record.** The group gave Claude dense Bell Systems papers from the 1920s and extracted information on how the cables were designed, which materials were chosen and what environmental considerations were originally weighed. Organizer Evan Dreyer compared searching these long, complex papers, with language unintuitive to modern readers, to "looking for a needle in a haystack."
2. **Compare documents against each other.** Dreyer used Projects, a Claude feature that let him upload multiple papers, to compare and crosscheck them and to demonstrate how Bell Labs thinking changed over time. He said that analyzing Bell's historical papers on submarine telephone lines with Claude covered almost all of the group's research.
3. **Read both sides of the dispute.** Claude helped review complex legal filings from each side. The team could then understand the arguments and differences of opinion without having to draw its own conclusions or being overly influenced by partisan writing.
4. **Publish the findings.** Dreyer used Claude's Artifacts feature to present an objective analysis on the project's website.
5. **Bring the company a workable proposal.** Anthropic's case study says this preparation lets grassroots groups match corporate expertise and approach companies as informed stakeholders with viable solutions, not as adversaries. Dreyer's advice was "Instead of getting mad, get involved."